The Artifact host (`*.frame.claudeusercontent.com`) and `code.claude.com` are Anthropic hosts that Claude Code's self-hosted Agent Proxy allows by default. Requests to these two aren't limited to `GET` and `HEAD` by default, and they can carry a body. A domain entry in a Claude Tag bundle can narrow this. If the entry limits a default-allowed host's methods or paths, sessions that the bundle applies to get only what your bundles allow for that host.